**What's the overall flow of the Create Plugin Settings example command in plugin-dev?**

Four steps make up create-settings-command.md, the example command in the plugin-settings skill of Anthropic's plugin-dev toolkit for Claude Code. First, Claude asks the user for preferences with the AskUserQuestion tool. Second, it parses the answers out of the AskUserQuestion result. Third, it uses the Write tool to create the settings file, `.claude/my-plugin.local.md`. Fourth, it informs the user about what was created. The command's file labels these steps "Ask User for Preferences", "Parse Answers", "Create Settings File" and "Inform User", in that order.